Tomás writes tooling for a recipe site, and his script refreshes a long style guide kept in a Claude API memory store. He wants to know how large the new text may be, and whether he must resend the text when only the document's location changes.

Both answers come from the `content` body parameter of the beta Update a Memory endpoint. It is optional, accepts a string or null, and holds the memory's new UTF-8 text. The ceiling is 100 kB, which is 102,400 bytes. Leaving `content` out keeps the stored text as it is, which suits a rename-only update.

```bash
curl https://api.anthropic.com/v1/memory_stores/$MEMORY_STORE_ID/memories/$MEMORY_ID \
    -H 'Content-Type: application/json' \
    -H 'anthropic-version: 2026-10-21' \
    -H 'anthropic-beta: agent-memory-2026-07-22' \
    -H "Authorization: Bearer $ANTHROPIC_API_KEY" \
    -d '{"content": "List ingredients in order of use."}'
```

Tomás checks the byte size of his guide against 102,400 before sending it.